**Will logging out of all Claude sessions kill my API keys? I've been putting it off because I figured it would revoke them.**

Your API keys are untouched. Logging out of all active sessions, which you do from Settings > Account on the web version of Claude, doesn't affect them. What it does end are your sign-ins on web browsers, mobile devices, desktop applications, tools such as Claude in Chrome and Claude in Slack, and Claude Code. Watch that last one, because tokens created with `setup-token` for continuous integration (CI) are signed out as well. Since the keys are unaffected, logging out everywhere also isn't a way to revoke one.